Consider a `SKILL.md` file whose `name` runs to 80 characters and whose `description` runs to 1,500. On a self-hosted Claude Managed Agents server, both exceed the defaults, which are `64` for the name and `1024` for the description. The name limit can be increased, up to a maximum of `255`, through `skills.max_name_chars` (`CMA_SKILLS__MAX_NAME_CHARS`). The description limit is changed through `skills.max_description_chars` (`CMA_SKILLS__MAX_DESCRIPTION_CHARS`).